**How Claude Code reports a model that cannot be used**

When an account lacks access to a model, Claude Code can switch to another model as a fallback. It announces the change with `Switched to <fallback> because <model> is not available`, filling in both model names. A model can also be unavailable on a particular provider deployment. In that case the user should read the message to the end and follow the fix it contains. The wording for this deployment case is `The model ... is not available on your <provider> deployment`.